**An admin permission that doesn't cover every setting**

The founder of a software startup handed day-to-day management of Claude in Slack to Ravi, a platform engineer. Ravi now wants to adjust which channels Claude may search, and is surprised to see "You don't have permission to change this setting. Your previous setting is unchanged." He suspects his role was set up incorrectly.

The role can be correct and still produce this error. In Claude Tag, the Claude app in Slack, some settings need an Owner of the Claude organization even when your role includes the **Claude Tag Admin** permission. **Channels Claude can search** is one of them. Ravi should ask an Owner of the Claude organization, not just another holder of **Claude Tag Admin**, to change that setting.